The deployment pipeline for a ferry line's internal timetable-planning assistant fires a health-check prompt at any workspace it is pointed to. The developer created a fresh workspace this morning for the safeguards rollout and is about to update the pipeline's target.

That update should wait. The ferry line has no Legacy Zero Data Retention (ZDR) arrangement, so on Claude Platform on AWS its new workspace was created without the **Enterprise Frontier Safeguards** card selected. Enterprise Frontier Safeguards (EFS), a beta feature, isn't active there yet. Requests shouldn't go to that workspace until EFS is turned on for it. The bucket gets added first, an Organization Admin turns on EFS for the workspace in the Claude Console, and only then does the pipeline, health check included, switch over.